Returning results one at a time is the wrong pattern when Claude requests `get_weather` and `search_database` in the same Claude API response. Both calls must be handled before the conversation moves on, with both results grouped in one `user` message. If one call is slow and async tools are in use, its entry in that message is a running result, and a later message delivers the outcome.